# Reference card: the Claude Code VS Code extension in version 2.1.268

Claude Code 2.1.268 came out on September 10, 2026. The table lists common tasks in the VS Code extension and what that release changed for each.

| Task | What 2.1.268 did |
|---|---|
| Reach the latest reply without a mouse | Added the "Claude Code: Focus last message" command, which put keyboard focus on the newest message in the conversation |
| Choose where an always-allow rule is stored | Let the Left and Right arrow keys change where the permission rule was saved |
| Manage plugins | Made the Manage plugins dialog apply installs, enables, disables and uninstalls to open sessions, with no restart |
| Approve an artifact action | Removed the "don't ask again" choice from some artifact permission prompts |

The first two rows were built for keyboard and screen reader users.

Two of the rows have a terminal counterpart. For plugins, the terminal's `/plugin` menu applied an install, enable or disable at the moment the menu closed, which made a follow-up `/reload-plugins` unnecessary. For artifacts, dropping "don't ask again" in VS Code matched how the terminal already behaved. The terminal also received a change of its own: its prompt for artifact data edits turned into a card listing how many documents were involved and who was able to open the artifact.

If a "don't ask again" option is missing from an artifact prompt in VS Code on this version, that reflects the release's intended behavior.